A records manager messages Luis, who owns their office's organization in Claude for Government: nobody on her team can get Claude to respond. Luis remembers a checklist that he completed during setup months ago, but he can't recall where it was.

That checklist is the **Readiness** page, which lists what the organization still needs before its members can use Claude. To reach it, Luis opens the organization admin portal and goes to **Settings > Readiness**. Once there, he reads the first unfinished required step, which explains why it is blocked. The step either gives him a button to the page where the fix is made or names who it is waiting on. Tenant administrators have a separate tenant Readiness page; the one under **Settings > Readiness** in the organization admin portal is the one for an organization owner like Luis.